**Q: Found a typo in MCP's communication guidelines, and I'd also like to change what one of the policies says. Same path for both?**

No, they take different routes. The MCP Governance Working Group stewards the Model Context Protocol content under `docs/community/` that covers governance, contributor-ladder, sep-guidelines, working-interest-groups, communication, antitrust, and project policies. Editorial revisions, such as typos, clarifications, and link fixes, land autonomously. Substantive revisions start with Working Group consensus and then follow the route set by the charter's Authority & Decision Rights table, so your policy change can't simply be merged as an edit. One exception covers both kinds of change: for pages with an owner assigned outside the group, and for group charter pages gated to Core Maintainers by CODEOWNERS, the group only proposes changes.